**Top-level Managed Agents resources with both delete and archive**

Some Claude Managed Agents (beta) resources give a choice between deleting and archiving, unlike agents, which can only be archived. Four top-level resources have both operations, together with create, retrieve, update and list. They are environments, sessions, vaults and memory stores. Python and TypeScript reach them under `client.beta`, and Go reaches them under `client.Beta`, where create and retrieve are `New` and `Get`.

```
client.beta.environments.delete  / archive   # Go: Environments.Delete / Archive
client.beta.sessions.delete      / archive   # Go: Sessions.Delete / Archive
client.beta.vaults.delete        / archive   # Go: Vaults.Delete / Archive
client.beta.memory_stores.delete / archive   # Go: MemoryStores.Delete / Archive
```